**Why did Claude's browser open an address nobody approved?**

An unexpected address reaching your driver's `navigate` can mean that nothing was set up to stop it. The Claude API leaves the URLs that Claude opens unfiltered, and the Python and TypeScript SDKs check URLs only when given a function to check them with. In the beta browser toolset, that function is the URL policy, passed as `url_policy` in Python or `urlPolicy` in TypeScript. With no policy passed, URL checking in the SDK is absent.